**The `/claude-api` command for thinking migration**

The `/claude-api` command lets Claude help move a project from extended thinking (`budget_tokens`) to adaptive thinking (an effort level) on the Claude API. One prompt migrates an existing project. It opens with the text below and continues with a reference to the migration guide's URL:

```text
/claude-api migrate from extended thinking to adaptive thinking in this project
```

A second prompt, starting `/claude-api check what moving off extended thinking changes in this project`, checks what would break. It ends with "Don't edit code."